**Q: I'm reviewing the Managed Agents MCP server (TypeScript) before extending it. Where is the agent allowlist enforced, and what happens if a new tool declares the wrong scope?**

The check behind `ALLOWED_AGENT_IDS`, the list of agents the server may serve, lives in one place: `src/scope.ts`. Each tool declares a scope when it is registered, and `src/tools.ts` runs the check from that declared scope. If a tool's scope doesn't match its schema, it throws when the server starts, so the mismatch shows up at launch. In this quickstart from anthropics/claude-quickstarts, those two files are the ones to read when auditing how access to agents and sessions is narrowed.